**Q: We're a multi-manager platform with several pods. My understanding is that Anthropic's "The AI Investment Firm" guide has each pod keep its own Claude setup apart from the others. Have I got that right?**

Yes. For fundamental long/short and multi-manager firms, the guide names one distinctive process: skills and memory are kept separate for each pod, meaning each investment team, so each team's context stays its own. As for where to begin, Anthropic recommends that these firms start with Claude on three kinds of work: coverage models in Excel, overnight earnings work, and the portfolio manager's morning brief. The guide's reasoning for any starting point is that it depends on where a firm's people spend their hours.